**Agent and skill phases in `complete-review.md`**

In `complete-review.md`, a sample Claude Code plugin command from the plugin-dev plugin's command-development skill (anthropics/claude-plugins-official), the agent and the skill each get four things to check. The code-quality-reviewer agent, launched in phase 2, examines code structure and organization, error handling patterns, testing coverage and documentation quality. Phase 3 hands the standards check to a skill:

```markdown
Use the coding-standards skill to validate:
- Naming conventions
- Code formatting
- Best practices adherence
- Framework-specific patterns
```